The Claude Platform on AWS service page in the AWS Console changes after Anthropic organization setup is complete. It shows a sidebar containing **Home**, **API keys**, **Quickstart**, and **Workspaces**, and the AWS Console prompts you to create a workspace. Note that workspace's ID, which is `wrkspc_` followed by an alphanumeric identifier. You can find the ID under **Workspaces** on the service page or in the Claude Console.